**How reworked parts affect OEE quality**

A part that needed rework to conform was not made right the first time, and first-pass yield therefore does not count it as good. This makes rework the ambiguous piece of the total count, which is good plus scrap plus rework according to each plant's convention. The total serves as the denominator in

```
Quality = good count / total count
```

the formula given by `reference/oee.md` in the `daily-production-report` skill of Anthropic's Claude for Manufacturing plugin.